A beta header is the Claude Platform mechanism for using experimental features and new model capabilities before they become part of the standard API. One example is the header that context editing requires:

```text
context-management-2025-06-27
```

Context editing clears selected tool results and thinking blocks from conversation history, and it is in beta on every model. Including this header on a Messages API request is what gives access to it.